A Slack thread, a Drive doc, a tracker ticket and a warehouse query can be drawn together by Claude into a single answer that none of those tools could give alone. Anthropic offers this cross-system combination as the reason that every added connection raises the usefulness of the others. The finding, that value compounds as tool and context access grows, came from Anthropic's own internal use of Claude Tag, which places Claude in shared team channels.